Sofía keeps her formatting hooks in `.claude/settings.json`, a file that she has never committed to git. She starts a Claude Code session with the `--worktree` flag to try out a feature in a git worktree, and only much later discovers that her formatting hooks never ran.

Claude Code 2.1.361, released on January 6, 2027, made this visible from the beginning. It added a start-up warning for a `--worktree` session that can't run the hooks of a git-ignored or untracked `.claude/settings.json`. Both cases count: a file that git is told to ignore, and a file that git simply isn't tracking, like Sofía's.

The addition is a warning, so it tells her about the gap without running the hooks. When she sees it at start-up, she knows not to rely on those hooks in that session.